A `tool_use` block is the content block Claude returns through the Messages API when it calls a tool. It carries an `id` for the call, the `name` of the tool and an `input` object with the arguments. A `text` block can come before it in the same assistant content array, as this JSON for a `get_weather` call shows:

```json
[
  {"type": "text", "text": "Let me check the weather."},
  {"type": "tool_use", "id": "toolu_abc123", "name": "get_weather", "input": {"location": "Paris"}}
]
```